**Exercise set: accepted or rejected?**

Predict the outcome of each request to Claude Managed Agents (beta). A `budget` is a hard cap on a session's cost at public list rates, and a deployment is a resource that starts sessions.

**1.** An existing deployment is updated with this body:

```json
{
  "budget": {
    "type": "limit",
    "max_list_cost": { "amount": "2000", "currency": "USD" }
  }
}
```

*Accepted.* Deployments take the same `budget` object as sessions, on create and on update. The amount is in cents, so the cap is $20.

**2.** A budget request sets `amount` to `"25.00"`.

*Rejected with a 400.* The amount must be a whole number of cents, and $25 is written `"2500"`. Zero and negative amounts fail too.

**3.** A budget request sets `currency` to `EUR`.

*Rejected with a 400.* `USD` is the only supported currency.

**4.** A deployment's budget is cleared on Monday and set again on Friday.

*Both accepted.* Removal is one-way for a session but reversible for a deployment. The clearing value is `"budget": null`, written as `budget=None` in Python, `budget: null` in TypeScript, `budget: nil` in Ruby, `Budget = null` in C#, `.budget(Optional.empty())` in Java, `.budget(Nullable::Null)` in Rust, `--budget null` in the CLI, `requestOptions: ['extraBodyParams' => ['budget' => null]]` in PHP, and `Budget: param.NullStruct[anthropic.BetaManagedAgentsBudgetLimitParam]()` in Go.

**5.** A session that has reached its cap is sent a `user.message`.

*Rejected with a 400.* The event would start new work. The error names the accepted settle events, which finish work already in progress: `user.tool_confirmation`, `user.tool_result`, `user.custom_tool_result` and `user.interrupt`.